**Comparison: School Problems and RileyBot's Reported Response**

RileyBot is a Claude-powered AI learning assistant for K-12 (school-age) students. Anthropic's case study on it identifies three common barriers to learning and says the platform removes them. The table sets each barrier beside the response described by the case study or by Adam Webster, RileyBot's architect.

| Barrier | Without RileyBot | With RileyBot |
|---|---|---|
| Fear of asking questions | Webster said a student who still does not understand after one answer may find it daunting to raise a hand again. | The student can ask again without judgment until the idea is clear. |
| Waiting for the teacher | While the teacher helps one student, three others might sit stuck. | Those students start with RileyBot, and Webster described them sorting the problem out themselves. |
| Need for personalized support | Budget constraints limit individual support at some schools. | The case study says responses are age-appropriate and based on learning needs. |

On the second row, Webster noted that students feel amazing afterward because they were in control of solving the problem, even though RileyBot assisted. The case study lists related outcomes: greater self-efficacy (a student's belief in their own ability) and confidence, and less classroom disruption because students get unstuck quickly. It also reports complete transparency for teachers and parents and strict K-12 safety standards.

Staffing is a further pressure. Many schools, the case study notes, struggle to find qualified teachers for subjects like physics and computer science. Webster sees AI as part of the solution: "This isn't about taking jobs—it's about filling huge gaps in education." He also holds that schools have a responsibility to introduce children to AI in a way that teaches good habits.